A museum network's reporting tool keeps a local tally of its calls to Claude, yet the tally never predicts when a refusal comes, because other teams' tools spend from the same allowance.

The tally is unnecessary. Once a key authenticates, responses from Claude Platform's Compliance API report the shared budget in three headers, so a client can ease off before any 429:

- `anthropic-ratelimit-requests-limit`: the per-minute request budget.
- `anthropic-ratelimit-requests-remaining`: what is left in the current window.
- `anthropic-ratelimit-requests-reset`: the RFC 3339 timestamp at which the window resets and the full budget is restored.

The tool can read the remaining count after each call and slow down until the reset time when it runs low. Two cases need care: responses from the Security posture endpoint, and from the remote session list with `order_by=updated_at`, can report their own limit in these headers instead of the shared one.